**Halting Claude Code's agentic loop after a batch of tools**

It is possible to stop Claude Code once a batch of tool calls is done, before the model is called again. The user gets a warning in the transcript, and because that message is kept in the conversation, Claude reads it when the conversation resumes. Its text is taken from `reason` or `stopReason` in the hook's JSON, or from stderr on exit 2. The halt comes from a `PostToolBatch` hook returning `continue: false` or `decision: "block"`.

```json
{
  "continue": false,
  "stopReason": "Stopped after this batch of tool calls."
}
```